A construction-estimating tool counts how many jobs the lead agent hands to its specialists. The developer merges all agent logs and finds each drywall assignment twice, once marked as outgoing and once as incoming.

Both entries describe one handoff. In Claude Managed Agents (beta), each agent of a multiagent session has a session thread, and message events are named from the viewpoint of the thread whose stream carries them. `agent.thread_message_sent` means this thread sent a message; `agent.thread_message_received` means one arrived here from another thread.

When the primary thread's agent delegates the drywall task, the primary stream at `/v1/sessions/{session_id}/events/stream` shows `agent.thread_message_sent` with `to_session_thread_id`, `to_agent_name` and `content`. The same task shows on the child's own stream as `agent.thread_message_received`. The tool should record which stream each event came from. On the primary stream, the sent events are the lead agent's tasks and follow-up messages to subagents.